**Letting one family of commands run outside the fence**

Fatima's release agent confines its shell commands, but the pipeline also builds container images. She wants the Docker commands to run outside the confinement as a fixed rule that she writes, with no request from the model each time.

The fit in the TypeScript Agent SDK is the `excludedCommands` field of `SandboxSettings`, the object given to the `sandbox` option of `query()`. It is a `string[]` that defaults to `[]` and lists commands that bypass sandbox restrictions:

```typescript
options: {
  sandbox: { enabled: true, excludedCommands: ['docker *'] }
}
```

Commands covered by an entry run unsandboxed automatically, without model involvement. That differs from `allowUnsandboxedCommands`, where the model asks to leave the sandbox and the request goes to the permissions system. The Claude Code documentation for `sandbox.excludedCommands` covers when an entry applies.